So that a user can review a customized plugin and install it directly, the finished package is presented with its `.plugin` extension. The user then sees a rich preview, can browse the files inside the plugin, and can press a button to accept the customization. This behavior is described in the packaging steps of cowork-plugin-customizer, the skill in Anthropic's knowledge-work-plugins repository that tailors plugins to an organization's tools and workflows.